Typed attributes, not dictionary keys, are what the Anthropic Python SDK provides for every field of a Claude model's metadata, `capabilities` included. A line written as if the Claude Models API result were a parsed JSON dictionary stops with a `TypeError`. The repair is to swap the square brackets for dots along the whole path on the model object `m`.

```python
# m["max_tokens"]      -> TypeError
# m["capabilities"]    -> TypeError
m.max_tokens
if caps := m.capabilities:
    caps.structured_outputs.supported
```